# Questions about privacy in custom Claude for iOS widgets

The answers below cover widgets that Claude makes in a chat for an iPhone or iPad, in beta on the Pro, Max, and Ultra plans. They are separate from the Claude widget that starts a new chat, dictation, or a photo.

**Are sensitive values hidden while my device is locked?**
Only under two conditions. First, the value has to be marked as private. Claude tries to mark values such as money, health, and messages this way, but it can miss some. Second, iOS hides marked values only if you turn off Lock Screen Widgets in Settings > Face ID & Passcode.

**Can a password or card number appear in a widget?**
It can. Claude is told not to show passwords or bank, card, or government ID numbers in a widget. Text that arrives from a connected app (a connector) can still show one.

**Do the things I enter stay on my device?**
Counts, streaks, lists, and other entries are saved on the device where you entered them, with no syncing to other devices and no copy in the device's backups. A widget is still able to send them to Claude, to a connected app, or to a site you allowed.

**If I delete the widget, are its requests to Claude erased?**
Not by the deletion itself. Anything the widget already sent to Claude as a request is kept according to Anthropic's data retention practices, even after the widget is deleted. That includes safety checks, which are the checks Claude can run on a widget's actions.